**Font suggestions in the typography-only prompt**

The typography-only prompt from the Claude Cookbook guide "Prompting for frontend aesthetics" (October 21, 2025) is a system-prompt addition about fonts. It offers Claude five style groups, labeled "Impact choices":

- Code aesthetic: JetBrains Mono, Fira Code, Space Grotesk
- Editorial: Playfair Display, Crimson Pro, Fraunces
- Startup: Clash Display, Satoshi, Cabinet Grotesk
- Technical: IBM Plex family, Source Sans 3
- Distinctive: Bricolage Grotesque, Obviously, Newsreader